**`workflow_run.status_ended` and `workflow_run.phase_ended` after an archive**

`workflow_run.status_ended` and `workflow_run.phase_ended` mark the end of a workflow run and of one of its phases in Claude Managed Agents (beta), where a run executes a multi-agent program written by the agent. When a session archive succeeds, every open run ends with `{"type": "stopped"}`, but the stream delivers neither the run's end event nor the end event of a phase that was still open. Listing the session's events returns them. A successful delete is different: no `workflow_run` event reports that the session's runs ended.